**My understanding is that someone on our team is supposed to look over what Claude for Manufacturing writes before a customer or supplier sees it. Is that how it's set up?**

That's correct. According to Anthropic, the skills in the Claude for Manufacturing plugin "are built to end with a person's review before work reaches a customer or supplier." The plugin has 17 skills, and it produces drafts of quotes, quality reports and supplier requests. A quote meant for a customer or a request meant for a supplier is designed to stop at a human check as the last step, so a person reviews it before it goes outside the company.